Interrupted by a phone call, Devon closed a claude.ai dialog before copying the token it showed for his GitLab webhook. He administers Claude for a design studio and was setting up automatic updates for the studio's plugin marketplace, the repository that lists its plugins. Now he is hunting for a way to see the token again.

Claude shows the webhook token for organization plugin sync only once. When it's lost, the fix is to replace the webhook, which produces a new token. The old token stops working, so finding a stray copy of it after the replacement won't help.

Devon removes and re-enables the webhook from the marketplace's **Configure webhook** dialog in **Organization settings**, then adds a webhook in GitLab with the new URL and token from that dialog. GitLab configurations for plugin sync are in public beta.